Rotation of a mounted repository's GitHub token targets the repository resource, so PHP code for Claude Managed Agents (beta) needs that resource's ID as well as the session's. Fetch the session's resources with `$client->beta->sessions->resources->list($session->id)` and read the ID, for example `$listed->data[0]->id` if the repository comes first. A `memory_store` entry in the same list has no `id`. With the ID saved as `$repoResourceId`, finish with `$client->beta->sessions->resources->update($repoResourceId, sessionID: $session->id, authorizationToken: 'ghp_your_new_github_token')`.